An analyst's script starts a slow sales forecast on a Model Context Protocol (MCP) server, sleeps for a fixed time, asks for the output and sometimes gets an error back. The forecast was simply still running. In SEP-1686 (Tasks, created 2025-10-20), `tasks/result` retrieves the result of a completed task, and the receiver that runs the task MUST answer with JSON-RPC error `-32602` (Invalid params) when the status is anything other than `completed`:

```json
{
  "jsonrpc": "2.0",
  "id": 72,
  "error": {
    "code": -32602,
    "message": "Cannot retrieve result: Task status is 'working', not 'completed'"
  }
}
```

The script should drop the fixed sleep, poll `tasks/get` for the status, and call `tasks/result` once it reads `completed`. This behavior belongs to the experimental tasks feature of the `2025-11-25` specification, and later changes are not reflected in the SEP.